**Q: If I set only `HTTPS_PROXY` in Claude Code managed settings, do I lose the localhost exemptions Claude Desktop adds? And what if I set `NO_PROXY` myself?**

In Claude Desktop on 3P 1.44121.1 or later, the two variables are handled separately for the agent (the Claude Code engine behind the Claude and Code tabs).

A managed `HTTPS_PROXY` replaces the app's proxy, and the app's loopback `NO_PROXY` entries stay in place, so you keep those exemptions.

A managed `NO_PROXY` replaces the app's list. When the app is also the one supplying the proxy, it appends its loopback entries to your managed value. That appending is tied to the app supplying the proxy, so a configuration that manages both variables can list the loopback entries itself, as in `localhost,127.0.0.1,::1,.example.corp`.